An API Connector's private key in Zoom's Conference Room Connector (CRC) is handled by two different admin-level classic OAuth scopes. Getting the key, along with listing API Connectors and getting one, is associated with `apiconnector:read:admin`. Updating the key, along with creating, updating and deleting API Connectors, is associated with `apiconnector:write:admin`. This split follows the `classic-scopes.md` reference that the oauth skill of the Zoom plugin for Claude provides in the anthropics/knowledge-work-plugins repository.